**Up to 128k tokens out, 1M tokens of context**

A job that reads a very long input and writes a long result depends on two numbers: the context window and the output ceiling. One model released on July 24, 2026, offered 1M tokens for the first and 128k tokens for the second, with no gap between its default window and its largest. That model was Claude Opus 5. Users of Dreams, then a research preview, gained support for it on August 1, 2026.